`gateway.extraVolumes` and `gateway.extraVolumeMounts` are the Helm values that mount a CA (certificate authority) bundle for the `ca_file` field of `mcp-proxy`, the proxy in the Claude Enterprise MCP tunnel stack. The proxy's fields themselves are indented under `gateway.config` in `values.yaml`. A dot in a field name such as `upstream.tls.ca_file` marks a nested key. Lines for `allowed_ips` are merged in without adding a second `upstream` key:

```yaml
gateway:
  config:
    upstream:
      allowed_ips:
        - 10.0.0.0/8
```